Dana runs a small cooking channel and spends her evenings trimming footage, typing out what she said and hunting for the moment the sauce finally thickened. She wonders whether one add-on for Claude could cover all of that.

VideoDB is a plugin in the Claude marketplace built for this range of work. Its listing covers video editing, transcripts, summaries, clips, highlights, Shorts and Reels, subtitles and video search. Dana can install it with the "Add to Claude" button on its marketplace page.

One detail tells her where the generated text comes from. Answers, summaries and translations are produced by VideoDB's hosted AI models. When she asks for a summary of a recipe video or a Spanish version of its transcript, those hosted models are the ones that write it.